**`claude/code_review` and `claude/diff`**

`claude/code_review` and `claude/diff` are the prebuilt classifiers that Anthropic ships with Claude Approvals (public beta, Team and Enterprise plans). A classifier answers a question about a pull request so that an approval rule can depend on the answer. Using either one means writing its name in a condition in one of the rules of the policy file, `.claude/approvals.yml`. This condition, for instance, names the first of them:

```yaml
if: "claude/code_review = pass"
```